# An Owner's questions before adding a tunneled connector

An Owner in Claude Enterprise was asked to add a connector for an MCP server behind an MCP tunnel, using **Tunnel OAuth configuration**, the setting that tells Claude which OAuth URLs to use. She went through the request with the engineer who runs the tunnel.

**Owner:** You sent several URLs. Which one is the connector URL?

**Engineer:** The MCP server's tunnel hostname with its path added, `https://docs.abc123.tunnel.anthropic.com/mcp`. The message also has the configuration values, the authentication settings to choose, and our OAuth client ID.

**Owner:** The authorization and token endpoints have different hosts. Is that a typo?

**Engineer:** No. Browsers open **Authorization endpoint**, `https://sso.example.corp/authorize`. It has to be public or on our corporate network, and it can't sit under `tunnel.anthropic.com`. Claude calls **Token endpoint**, so it uses the tunnel hostname of the authorization server's route, `https://auth.abc123.tunnel.anthropic.com/oauth/token`. I took both paths from the server's metadata without changing them.

**Owner:** This server already has a connector.

**Engineer:** Remove it first. Each member will need to connect again afterward.

**Owner:** Where do I find the setting?

**Engineer:** In claude.ai, open **Organization settings > Connectors**, click **Add** or **Add connector**, and pick the custom connector option. Choose **Web** if it asks for a type. Enter the URL and name, then choose the authentication settings. Open **Advanced** if the dialog shows it. With OAuth as the **Sign-in method**, turn on **Tunnel OAuth configuration** under **OAuth client**, enter the values and client ID, and click **Add**.